**Do I need to harden the EFS bucket myself afterwards (versioning, encryption, public access), or is that already handled?**

The Terraform setup file for an Enterprise Frontier Safeguards (EFS) customer-held S3 bucket on Claude Platform configures all of it. Object ownership is `BucketOwnerEnforced`, and versioning is enabled. The four public access blocks, `block_public_acls`, `block_public_policy`, `ignore_public_acls` and `restrict_public_buckets`, are all `true`. Default encryption uses the KMS key that the same file creates:

```hcl
rule {
  bucket_key_enabled = true
  apply_server_side_encryption_by_default {
    sse_algorithm     = "aws:kms"
    kms_master_key_id = aws_kms_key.retention.arn
  }
}
```

Each setting carries `prevent_destroy = true`, so Terraform refuses a plan that deletes or replaces it while its block remains in the file. Don't edit the bucket configuration after applying, except to set `review_expiry_days`.